Choosing the 1-hour cache over the 5-minute cache adds $6 per million tokens written, since the two write prices are $16 and $10. Reading from the cache costs $0.20 per million tokens. So writing 500,000 tokens costs $5 with the 5-minute option or $8 with the 1-hour option, and reading that many tokens costs $0.10. These prompt caching rates apply to Claude Mythos 5.2, which requires organization verification; read pricing varies across other Claude models.